Seeing what is happening in a Valuecase digital sales room or onboarding space, and who is involved, means looking at action plans, form submissions, comments and owners. Claude can list these with `list_space_action_plans`, `list_space_form_submissions`, `list_space_comments` and `list_space_owners`, and it can add a comment with `create_space_comment`. The Claude marketplace listing that provides this group of tools is the Valuecase App.